**Worked example: sizing the tool overhead of a debugging assistant**

A team is building a debugging assistant, a system in which Claude helps diagnose and fix issues in code. It relies on the text editor tool so that Claude works directly on the code base instead of only suggesting changes. The request, written with the Python SDK for the Claude API, looks like this:

```python
import anthropic

client = anthropic.Anthropic()

response = client.messages.create(
    model="claude-opus-5-6",
    max_tokens=1024,
    tools=[
        {
            "type": "text_editor_20250728",
            "name": "str_replace_based_edit_tool",
            "max_characters": 10000,
        }
    ],
    messages=[
        {
            "role": "user",
            "content": "Can you check my utils/helpers.py file for any performance issues?",
        }
    ],
)
```

**Step 1: confirm the version.** The team wants to control truncation when Claude views large files, which is the job of the optional `max_characters` parameter. That parameter arrived on July 28, 2025 with `text_editor_20250728`, a release that also fixed some issues and otherwise matched `text_editor_20250429`. Earlier versions are not compatible with `max_characters`.

**Step 2: find the overhead.** Claude Opus 5.6 belongs to the group of Claude 4.7 and later models. For that group, and for Claude Mythos Preview, `text_editor_20250728` requires 974 additional input tokens.

**Step 3: multiply.** Suppose the assistant sends 2,000 requests in a day, each including the tool. The overhead is 2,000 × 974 = 1,948,000 input tokens.

**Step 4: compare with an older model.** On Claude Sonnet 4.6 (`claude-sonnet-4-6`), one of the Claude 4.6 and earlier models, the same tool version needs 745 additional input tokens. The daily figure becomes 2,000 × 745 = 1,490,000, which is 458,000 fewer.

Both totals count only the tool's fixed addition. The base tokens of each request come on top, and a token count is not a cost until the chosen model's prices are applied.